**We model our services, teams and customers in incident.io. Which part of the incident.io plugin for Claude deals with those records?**

That is the `catalog` skill. It covers the organisation's catalog in incident.io, starting with the catalog's types and entries. The plugin's listing names services, teams, components, customers and users, and adds "whatever else it models", so the skill is not confined to those five. Beyond the types and entries themselves, the skill covers their attributes and the references between them. It is one of six skills shown for the plugin, next to `architecture`, `architecture-author`, `doctor`, `extensions` and `incidents`.